At a boutique firm, a partner keeps rewriting junior lawyers' opening drafts because they don't follow the house way of laying out agreements and memos. He asks whether any tool can produce a starting draft that already looks like the firm's own work.

Legora, listed on the Claude Marketplace as a legal work platform powered by Claude, makes that claim for its drafting capability. In Legora's words, users can "generate first drafts of agreements and memos that reflect your firm's own conventions." The description covers both document types the partner cares about, agreements and memos. It also specifies first drafts, so what Legora describes is a starting point shaped to the firm's conventions, which the partner and his team would then take forward.